# Questions and answers on type definitions in the Claude Analytics API

**How does the Claude API's organization Analytics reference identify a person?**
It uses the `AnalyticsUser` object, which represents a user in the organization by tagged id and email address. The object has three fields: `type`, `id` and `email_address`.

**What values do those fields hold?**
The object type in `type` is always `"user"`. The `id` string is a tagged user identifier of the form `user_...`, and the `email_address` string is the email address of the user.

**Is `AnalyticsUser` the same as `AnalyticsUserActivity`?**
No. `AnalyticsUser` says who a user is, while `AnalyticsUserActivity` holds per-user activity data for a given day.

**By which dimensions can user activity be grouped?**
There is one. `AnalyticsUserGroupBy` has the single value `"rbac_group_id"`, which refers to an RBAC (role-based access control) group. Skill activity offers more choices, since `AnalyticsSkillGroupBy` accepts `"product"`, `"rbac_group_id"` or `"user_id"`.

```
AnalyticsUserGroupBy  = "rbac_group_id"
AnalyticsSkillGroupBy = "product" or "rbac_group_id" or "user_id"
```

**Which object describes a skill's Office Agent activity?**
Two objects do, at different levels. For a single skill on a given day, `AnalyticsSkillOfficeMetrics` holds Office Agent activity metrics broken out by Office product.

**What does `AnalyticsSkillOfficeProductMetrics` cover?**
It holds Office Agent activity metrics for a single skill on a given day within one Office product only.